`analyst` is the Allotrope Simple Model (ASM) field for the operator's name, with "jsmith" as an example value. The field classification guide of the instrument-data-to-allotrope skill (Bio-Research plugin) places it at the level of `<technique>-document`, the document for per-run or per-sequence data, and not in individual measurements. A reviewer, with the example value "Pending", is handled differently: the guide lists it as a custom or extension field.